If your Azure subscription has key vaults in several regions, location can help you choose which one holds the key for Claude Platform or Claude Enterprise. With customer-managed encryption keys (CMEK), Anthropic's application uses that key to wrap and unwrap other keys. Latency is at its lowest when the Azure Key Vault is in `eastus2` or `northcentralus`.